Claude for Google Workspace needs only one install from the Google Workspace Marketplace. That single install adds the Claude sidebar to Google Docs, Google Sheets, and Google Slides, so there are no separate extensions for each app. It is in beta for Pro, Max, Ultra, Team, and Enterprise plans, and it requires a Google account that is allowed to install Marketplace apps.